"Claude in Production: Executive Briefings" is a webinar series from Anthropic. It consists of live briefings for technology and security leaders, and its subject is what it takes to run Claude, Anthropic's AI model, safely at enterprise scale. Anthropic describes the intended audience as executives and the leaders who work alongside them.